# How to Get scvi-tools Installed and Training on a GPU

These steps follow the troubleshooting guide in the scvi-tools skill of Anthropic's bio-research plugin.

**Step 1: Clear import errors.** A failed import is most likely caused by missing dependencies. Install them with `pip install scvi-tools[all]`.

**Step 2: Confirm that PyTorch sees the GPU.** When no GPU is detected, either CUDA is not installed or the versions do not match. Compare what PyTorch reports with what the system has.

```python
import torch
print(f"CUDA available: {torch.cuda.is_available()}")
print(f"PyTorch version: {torch.__version__}")
print(f"CUDA version: {torch.version.cuda}")
```

```bash
nvidia-smi
nvcc --version
```

**Step 3: Reinstall PyTorch for the matching CUDA.** Run one of these two commands, depending on the system version.

```bash
pip install torch --index-url https://download.pytorch.org/whl/cu118  # For CUDA 11.8
pip install torch --index-url https://download.pytorch.org/whl/cu121  # For CUDA 12.1
```

**Step 4: Handle CUDA out-of-memory errors.** This error means the model or batch does not fit in GPU memory. The guide lists five fixes to try in order:

1. Lower the batch size from its default of 128 with `model.train(batch_size=64)`.
2. Build a smaller model with `n_latent=10` and `n_layers=1`.
3. Keep fewer genes, selected by `sc.pp.highly_variable_genes(adata, n_top_genes=1500)`.
4. Call `torch.cuda.empty_cache()` between models.
5. If the GPU is still too small, train on the CPU with `model.train(accelerator="cpu")`.

**Step 5: Watch the loss.** Should the training loss become NaN, the guide's quick-diagnosis table names bad data or the learning rate as the likely cause and recommends looking for all-zero cells or genes.